**Claude for Excel: reading before answering**

Claude for Excel does not guess when it is asked about a workbook. It first reads all of the sheets and then explains how they connect. This order prevents errors that come from incomplete context. In the Claude Academy tutorial on HR headcount planning, Claude read all four sheets of the model before returning a diagram of how data flows from Assumptions through to Summary. Claude for Excel is available on all paid plans.